**Q: My AnnData already has a UMAP that I spent time on. If I run the veloVI `run_velocity_analysis` pipeline, it should keep that embedding, right?**

Right. The `run_velocity_analysis` function, from the veloVI reference in the scvi-tools skill of Anthropic's bio-research plugin, runs `sc.pp.neighbors` and `sc.tl.umap` only if `X_umap` is missing from `adata.obsm`. These are its steps after training the veloVI `model`:

```python
adata.obs["latent_time"] = model.get_latent_time(n_samples=25)
adata.layers["velocity"] = model.get_velocity(n_samples=25)

scv.tl.velocity_graph(adata, vkey="velocity")

if "X_umap" not in adata.obsm:
    sc.pp.neighbors(adata)
    sc.tl.umap(adata)
```

Latent time, a pseudotime derived from velocity, is stored in `adata.obs["latent_time"]`, and the velocities go in `adata.layers["velocity"]`. Both use 25 samples. The velocity graph, needed for visualization, is computed every time, with no such condition on it.